Updates from a shipyard's hull inspection job sometimes suggest tools for Claude to use next, and the Claude Messages API rejects them with the 400 error ``a `tool_result` that holds a `tool_reference` block``. With async tools, a running or late result can't carry those blocks. The repair depends on the result:

- **First result:** once the tool has finished, send one final result instead, containing only the blocks.
- **Progress update:** remove the blocks, and drop the result if nothing remains. If the `user` message is then empty, don't send the request. Send the call's next result when it's ready.
- **Late result that ends the call:** remove the blocks. If `content` is then empty, add short text saying how the call ended.

Claude doesn't receive what is removed. If it might need the blocks in the last two cases, turn that call into an ordinary call with only those blocks.